# Lecture notes: the lower half of the `ant` credential order

The Anthropic CLI (`ant`) tries credential sources in a fixed sequence and uses the first that matches. API keys and auth tokens occupy steps 1 and 2. These notes cover what happens when neither is in play.

| Step | Source | Condition |
|---|---|---|
| 3 | Profile named by `--profile` or `ANTHROPIC_PROFILE` | |
| 4 | Workload Identity Federation env vars | |
| 5 | Claude Models on Google Cloud (Anthropic managed) settings | |
| 6 | Claude Platform on AWS settings | |
| 7 | Microsoft Foundry | `ant` 2.6.0 or later |
| 8 | Amazon Bedrock | `ant` 2.15.0 or later |
| 9 | Active or default profile on disk | |

**Profiles appear twice.** A profile you name explicitly outranks federation and every platform. A profile that is merely active or default is the final fallback, used only after steps 1 to 8 have all missed.

**Federation precedes the platforms.** A machine with both federation variables and AWS settings authenticates through federation.

**Selecting Foundry.** Any of `ANTHROPIC_FOUNDRY_API_KEY`, `ANTHROPIC_FOUNDRY_AUTH_TOKEN` or `--foundry-resource` triggers step 7. The variable `ANTHROPIC_FOUNDRY_RESOURCE` by itself does not.

**Selecting Bedrock.** Step 8 is triggered by `ANTHROPIC_BEDROCK_REGION` or `--bedrock-region`.

**How the SDKs compare.** Remove steps 5 through 8 and the result is the order that current Anthropic SDKs follow, with federation still ahead of the active profile. Three older lines swap that pair and try the active profile first: Python before 2.0, TypeScript before 1.0 and PHP before 1.0. TypeScript before 1.0 gives a `default` profile the same early position.